**`delivery.secret` on a refresh**

`delivery.secret` is the client-supplied webhook signing secret in the MCP Events Extension proposal (SEP-3415, 2026-10-05). When `events/subscribe` refreshes an existing subscription, the supplied value replaces the stored one, which is how a client rotates it.

```jsonc
"delivery": {
  "mode": "webhook",
  "url": "https://proxy.example.com/hooks/client123",
  "secret": "whsec_<base64-of-24-to-64-random-bytes>"
}
```

For a short grace window the server SHOULD dual-sign with the old and new secrets, using Standard Webhooks multi-signature, so in-flight deliveries verify under either.